An advisor who wants to see which of a prospect's accounts were reviewed, and what each one holds, finds the answers in two separate tables. Account type, custodian or provider, and statement date appear in the one headed Accounts in Scope. Tickers or fund names, listed account by account, appear under Holdings Snapshot. Both tables belong to the prospect summary template that the prospect-intake skill uses in Claude for Financial Advisors, Anthropic's plugin of workflows for financial advisors.